Outside the Opus, Fable and Mythos families, few models can take a task budget, but those few are covered on each platform that has the feature. A task budget is an advisory token total for an agentic loop, in beta on the Messages API. Even the platforms with shorter model lists, Claude Platform on AWS and Microsoft Foundry (hosted on Azure), include the same single Haiku model and the same two Sonnet models as the Claude API. Those models are Claude Haiku 5.5, Claude Sonnet 5.5 and Claude Sonnet 5.6.